**Who decides how much Claude thinks?**

There are two approaches on Claude Platform. In one, the developer sizes thinking manually through `budget_tokens`; this is extended thinking, the mode of earlier models. In the other, the model chooses its own amount of thinking while the developer steers it with the effort parameter; this is adaptive thinking. Claude Haiku 5.5 supports the second approach, and a Claude API request to it that leaves effort unspecified runs at the default of `medium`.